A risk list is due for a moving company's agent, which reads customer reviews on public sites and posts quotes to lead forms. The engineer has written "site might be down" and run out of ideas.

Three entries belong on any such list for the browser use tool (`browser_toolset_20260801`), which lets Claude act on webpages in a browser you run. They are general agent limitations that carry over from the computer use tool, the one that gives Claude a full desktop: latency, vision accuracy and prompt-injection risk.

Each touches this product. Latency affects how quickly a quote gets posted. Vision accuracy matters whenever Claude works from screenshots and viewport coordinates. Prompt injection matters because everything a live page supplies, review text included, is untrusted input, and Claude's actions can have real effects. The computer use tool's documented limitations are where the engineer finds the detail on all three.